**Changing which files sandboxed commands can touch**

With no configuration, Claude Code applies its default read and write limits to sandboxed commands. Widening or narrowing those limits is done with arrays of paths named `allowRead`, `denyRead`, `allowWrite`, `denyWrite`, and `ask`. Turning filesystem isolation off is done with a Boolean called `disabled`, and a second Boolean, `allowManagedReadPathsOnly`, limits `allowRead` to entries from managed settings. All seven keys belong to the `sandbox.filesystem` object, which any of the four settings files (user, project, local, managed) can contain.